**Q: How many screenshots fit in a 200k context window?**

It can fill up in well under 100, according to Anthropic's May 2026 article "Best practices for computer and browser use with Claude". In a computer use agent, every action generates a new image, so screenshots accumulate fast. Anthropic puts the cost of each screenshot at roughly 1,000–1,800 tokens, depending on resolution. Images also don't have the window to themselves: the system prompt, tool definitions and text content all take up space. The "well under 100" estimate is what Anthropic gives after accounting for those.